For a small command-line tool, a site reliability engineer wants Claude's words to show up in the terminal as they are produced. He does not care about any other kind of event, and his first version is cluttered with branches that discard everything except the words.

The `.text` method of `MessageStream` in the Anthropic Ruby SDK removes that clutter. `MessageStream` is the object returned by `messages.stream`, and its `.text` method iterates over just the text deltas, the small pieces of new text in the stream.

```ruby
stream = anthropic.messages.stream(
  max_tokens: 1024,
  messages: [{role: :user, content: "Say hello there!"}],
  model: :"claude-sonnet-5-6"
)

stream.text.each { |text| print(text) }
puts
```

In this code, `anthropic` is the SDK client. Each `text` value is printed right after the previous one, and the final `puts` ends the line.